**Knowing when a desktop task should keep going**

As long as Claude's response includes calls to members such as `screenshot` or `left_click`, your application has more to do: execute those calls with its handler functions, return the `tool_result` blocks through the Claude API, and read the next response. A response with no member tool calls is the exit condition. This repeating cycle of running actions and reporting their results is called the agent loop, and you write it when handling calls from the computer use toolset, `computer_toolset_20260801`, yourself.